**Q: My terminal doesn't know the command `ant apply`. Which release has it, and what kinds of things can it manage?**

`ant apply` arrived in version 1.30.0 of the `ant` CLI on September 3, 2026, so upgrade to at least that version. It creates and updates five kinds of Claude Platform resources from files in your repository: agents, environments, skills, memory stores, and deployments.

Write one description per resource in a file, then run:

```bash
ant apply
```

The command prints a plan for you to approve. It also writes a lockfile named `claude-lock.json`. Commit that file, because it is what makes later runs, whether on your machine or in CI, update the same resources instead of creating new ones.